The product lead for a tax-filing tool is worried because her daily user count looks tiny next to that of a friend's chat app. She wonders whether she is even watching the right number.

According to the metrics-review skill, part of the product-management plugin in Anthropic's knowledge-work-plugins repository, the timeframe for counting active users should match how often the product is naturally used. DAU, daily active users, suits daily-use products such as messaging and email. WAU, weekly active users, suits weekly-use products such as project management. MAU, monthly active users, suits less frequent products, and the skill names tax software and travel booking as examples. Her friend's chat app belongs with DAU, while her tax tool belongs with MAU, so she should make the monthly count her main measure of active usage.